Thinking blocks are a kind of content block that can appear in a Messages API response next to text blocks and `tool_use` blocks (the blocks that hold tool calls). A Claude Academy lesson recorded in September 2026, with code for Claude Sonnet 5 (`claude-sonnet-5`), noted that the Claude models current at that time could add them. The lesson's Python code for streaming tool calls ignores thinking blocks, and results may differ on newer models.